**I've integrated plenty of APIs, so I assumed the version header is mandatory when listing Claude Academy enrollments. Is it? And how do I pass the key?**

For `GET /v1/organizations/academy/enrollments`, `anthropic-version` is an optional header. Anthropic's example request still sets it, with the value `2026-10-21`. The key in that example travels as a bearer token in the `Authorization` header:

```bash
curl https://api.anthropic.com/v1/organizations/academy/enrollments \
    -H 'anthropic-version: 2026-10-21' \
    -H "Authorization: Bearer $ANTHROPIC_API_KEY"
```

The variable name is generic, but the value has to be an Admin API key holding the `read:academy` scope. Your organization also needs to be on Claude Enterprise: Claude Platform (Claude Console) organizations and organizations with HIPAA readiness enabled don't have this endpoint.